A Compliance Access Key for the Compliance API has its access fixed at the moment of creation, so the organizations it should cover must be decided beforehand. A newly made key covers a single organization, except when it is created at admin.claude.com. Only organizations that belong to a Claude Enterprise tenant can have this type of key.